Leaner context, fewer round-trips and faster responses are the three benefits that Anthropic attributes to combining a pair of client-side patterns across several Model Context Protocol (MCP) servers. The first pattern defers loading tool definitions until the agent needs them and is called tool search. The second handles tool results in sandboxed code before anything reaches the model and is called programmatic tool calling. Anthropic says these patterns compose naturally when a client works with multiple servers.